The JSON schema cache is the one thing retained when Claude structured outputs run under zero data retention (ZDR). A schema is cached for up to 24 hours since its last use, while prompts and Claude's outputs are not stored. Strict tool use (`strict: true` on tools) is covered by the same terms because it uses the same grammar pipeline. ZDR eligibility is qualified, and restrictions apply to Covered Models.